A backend developer named Tomás wraps all his Claude API calls in one small HTTP helper that sets only a content type and an authorization header. He now wants to reuse it for adding a certificate authority's certificate to his company's tunnel, and he asks whether the helper needs any change.

It does. That request goes to the Create Tunnel Certificate endpoint (`POST /v1/tunnels/{tunnel_id}/certificates`) of the Tunnels API, and the Tunnels API is in research preview. Its requests must send one more header:

```
anthropic-beta: mcp-tunnels-2026-06-22
```

The requirement covers the Tunnels API as a whole, so Tomás should have his helper add the header for every Tunnels API call. Research preview status has a second consequence for him: the API may change without a deprecation period, so his wrapper may need updating with no such period to plan around.